Live suggestions, automated prompt writing, and extraction of key metadata from long documents were three jobs given to Claude 3 Haiku by a company building an AI knowledge worker for leading financial and legal services firms. The model helped run complex, multi-step workflows for that company's customers. Those three uses were described in Anthropic's May 30, 2024 tool use announcement by Divya Mehta, Product Manager at Hebbia.